# Reading the evidence: what Anthropic's token-trimming tests covered

A measured saving transfers to another Claude API workload only when the conditions are similar, so each result should be read with its setup.

**The issue-triage agent.** This agent ran on an earlier model and worked through 20 real bug reports, screenshots included, from a public repository. A longer variant of the same job used 2.6 times the tokens. Prompt caching was on, and two input-trimming levers, image resizing and tool search, lowered the cost of both runs further. Image resizing right-sizes vision inputs such as those screenshots. Its counterpart for web content is dynamic filtering in the web fetch tool, which keeps boilerplate out of fetched pages.

**Session length.** The two run lengths also separated the context lifecycle levers, tested on an earlier model without preserved thinking. These were context editing, compaction, and a prune in the agent's code that shortened long search results.

| Lever | 20-issue run | Long run |
| --- | --- | --- |
| Context editing | cost up 73% | no change |
| Compaction | little or no saving | 32% saved |
| Prune | little or no saving | 39% saved |

A session has to be long enough to need these levers before they pay. The prune result doesn't carry over to models with preserved thinking, where the prune must not be used.

**The table test.** Here prompt caching was not used at all. Claude Sonnet 5 faced 25 aggregate questions (sums, filtered counts, group-bys, a date filter) about a 1,862-row CSV. With the table pasted in, at about 91,000 input tokens per request, it got 7 right for $5.01. With a Files API upload and code execution, it got all 25 right for $0.40, about a twelfth of the cost. Claude Opus 5 followed the same pattern.